**Someone in our org has a spend limit increase request waiting. Can I approve it from a script?**

Yes. The Claude API has an Approve Spend Limit Increase Request endpoint for this: `POST /v1/organizations/spend_limit_increase_requests/{spend_limit_increase_request_id}/approve`. It acts on a pending request, which you identify by putting its ID in the `spend_limit_increase_request_id` path parameter. The `anthropic-version` header is accepted but optional. The body carries the new limit as `amount`, a string in minor currency units.

```bash
curl https://api.anthropic.com/v1/organizations/spend_limit_increase_requests/$SPEND_LIMIT_INCREASE_REQUEST_ID/approve \
    -H 'Content-Type: application/json' \
    -H 'anthropic-version: 2026-10-21' \
    -H "Authorization: Bearer $ANTHROPIC_API_KEY" \
    -d '{
          "amount": "50000",
          "period": "monthly"
        }'
```

This call approves the request with a monthly limit of $500.00 for an organization billed in USD.